A research lab's tooling lead, Ingrid, has added dozens of skills to a shared agent, and colleagues say one of them never seems to get picked. Her test so far is to ask the agent in chat which skills it knows about and count the answers.

The TypeScript Agent SDK offers a direct check. The response from `getContextUsage()` has an optional `skills` object with two counts, `totalSkills` and `includedSkills`. Comparing them shows whether every skill that Claude Code discovered made it into the skill listing. If the numbers differ, Ingrid can read `skills.skillFrontmatter`, which has entries for the included skills, and see whether the neglected skill is among them.

```typescript
// q is the Query object that query() returned
const { skills } = await q.getContextUsage();
if (skills && skills.includedSkills !== skills.totalSkills) {
  console.log(skills.skillFrontmatter.map((s) => s.name));
}
```